Bioinformatician Nadia wants her agent to call a sequence-alignment program from the shell. She needs to know what the sandbox image already contains and where to add her program.

The answer is the `Dockerfile` of the self-hosted Docker demo in Anthropic's claude-quickstarts repository. It builds on `debian:12-slim`. On top of that it adds the `ant` CLI, whose version is pinned by `ARG ANT_VERSION` and which is fetched for the image's architecture, plus `rg`, `git`, `curl` and `jq`. The image sets `ENTRYPOINT ant beta:worker run`, so each per-session container starts the worker that serves the session's tools, including `bash`.

The demo leaves further software to its users, who add whatever else their agents need. Nadia adds her alignment program to the `Dockerfile` and runs `./start.sh`, which builds the image before polling the environment for sessions.